**Q: I'm new to estimating software. When an RFQ has holes in it, does the customer-inquiry-intake skill just give me one big list of problems?**

It gives you two lists. The customer-inquiry-intake skill, part of Anthropic's Claude for Manufacturing plugin in the anthropics/claude-plugins-official repository, keeps separate registers for gaps in an RFQ (a customer's request for price and delivery). One register holds requirements that were never stated. The other holds requirements that were stated two different ways. They are split because the remedies differ: a missing requirement needs a question to the customer, while a conflicting one needs a decision. Each register says why an item matters, and the ambiguous register also lists every value found, each with its source.